**Which models can we still use in Claude Code once ZDR is on? I've heard some get restricted and I'm worried we'll lose most of them.**

The restrictions under Zero Data Retention (ZDR) on Claude for Enterprise concern four Covered Models: Claude Fable 5.2, Fable 5.1, Fable 5 and Claude Opus 5.6. Other models, Opus 5.5 among them, remain available in Claude Code. For the three Fable models, which require data retention by default, the Covered Models policies decide access. Opus 5.6 needs data retention unless Anthropic confirms your eligibility to use it under ZDR for internal use and you accept any required terms.